Engineers who want to see how async agent systems are built for production, with real implementations rather than theory alone, are the audience for a session that Anthropic and Cognition present together. Async agents are agents that handle complex tasks independently. The session is billed as a technical deep dive that also shows architectural decisions and the practical learnings gained from building such systems. It is available on demand under the title "Mastering Async Agents: Production Insights from Cognition Labs".